A monitoring script at a language-learning app company remembers the newest timestamp it has seen and asks only for records after it. One week, a colleague's sign-off on a security setting never reaches the alerting system, although every run finished without errors.

The cause may be late arrival. The Compliance API Activity Feed usually has a 1-minute indexing lag, but any Security posture activity can become queryable later than that. When it finally appears, its `created_at` lies in the past, possibly behind the point the script has already passed. An integration that only goes forward, whether it follows a cursor or keeps advancing `created_at.gte`, never sees that activity.

The remedy is to stop relying on a forward-only position. Each run should read the last 4 hours again and skip any `id` already stored, with a 15-day re-read once a day.